**What skill scanning in Claude Desktop on 3P leaves unchanged**

Skill scanning in Claude Desktop on third-party (3P) changes some characters in the text files of skills and plugins that get **Pass** or **Caution**, but the changes have limits. File names stay as they are. Files that the scan skips, such as PNG and JPEG images and PDFs, also stay as they are. A skill or plugin that was saved before an administrator turned on scanning keeps its original characters until the user saves it again.